Among the predefined IAM roles in Claude Models on Google Cloud (Anthropic managed), only `roles/claude.admin` opens the Claude Console, so an administrator can allow the app for just the organizational units where those role holders sit. In the Google Admin console, that means clicking **Select org units**, then **Include organizations**, and checking each relevant unit. The alternative is to keep the top organizational unit selected, which includes all users. Both choices are made under **Scope**.